**Version 1 or version 2 for a conversation that has seen both?**

Consider a conversation that began under version 1 of your prompt and tools, then completed a request under version 2. Version 2 is the one to keep sending on a Claude model with preserved thinking, because the most recent reasoning followed it and a return to version 1 would invalidate that reasoning. The rule on the Claude API is to pin each running conversation to the `system` and `tools` of its last successful request. Safety-related updates still go in, appended as a system message or a `tool_removal` block (beta header required).